**What makes Claude adoption last at a nonprofit**

When using AI stops being optional and becomes part of what roles expect, staff need colleagues they can turn to for support. Lasting adoption of Claude therefore depends on expertise built inside the organization. The Claude for nonprofits admin guide, in its advice for Phase 4 (Expansion), identifies who fills that role: trained champions, who form a peer support network that scales the organization's impact.